# Worked Example: One Week Through Common Room's weekly-brief Command

This example follows an imagined sales rep who runs the weekly-brief command from the partner-built Common Room plugin in Anthropic's knowledge-work-plugins repository. The rep has a calendar connector available, which the command refers to as `~~calendar`.

**Setting the window.** The rep supplies no argument, so the default applies and the briefing covers the next 7 days. Had the rep typed a date range, it would have been passed in through "$ARGUMENTS" and used in place of the default.

**Selecting meetings.** Suppose the calendar holds four entries:

| Day | Meeting | Outcome |
|---|---|---|
| Monday | Internal team standup | Filtered out |
| Tuesday | Call with a prospect | Kept |
| Wednesday | Call with a partner | Kept |
| Friday | Call with a customer | Kept |

The command tells Claude to retrieve all external customer-facing meetings through `~~calendar` and to drop internal ones, concentrating on customer, prospect and partner calls. Three meetings remain.

**Researching.** Each of the three gets the same treatment under the command's instructions. For the Tuesday call, Claude is to carry out account research and, in parallel, contact research on the attendees. The Wednesday and Friday calls are handled likewise.

**Compiling.** The instructions ask for a single document. It contains a week overview plus three meeting sections in date order: Tuesday, Wednesday, Friday. Claude is told to keep every meeting section "tight and scannable," so that the rep can read the entire briefing in under 10 minutes.